**Q:** During code review someone suggested removing `MaxIterations` from our Go tool runner. Their argument was that our handlers already refuse anything unapproved, so the loop polices itself. Sound reasoning?

**A:** Leave it set. An approval check and `MaxIterations` do different jobs in the Go SDK's beta tool runner for the Claude API (`BetaToolRunner`, from the `toolrunner` package). The check inside a handler prevents one piece of work from running: the handler returns an error, and that error goes to Claude as a `tool_result` with `is_error: true`. `MaxIterations` is what bounds the tool use loop, the cycle of requests and tool executions that the runner drives for you. Keep that bound in place even when every sensitive handler can deny calls by returning errors.